Teams that each want Claude API traces sent to their own observability platform share a small budget: ten endpoints across the whole organization. Entries that currently receive nothing because they show **Disabled** are part of that tally, just like active ones. The rule behind this is the Claude Platform cap on OpenTelemetry destinations, the saved OTLP endpoint and authentication settings that the API exports spans to.